Sofia turned on local server access in her sandbox configuration, and now nothing launches on her Windows machine. Her script's command exits with code 19.

Anthropic Sandbox Runtime (srt) on Windows (alpha) refuses to start a session whose `network.allowLocalBinding` value differs from the loopback mode installed on the machine. The refusal applies in either direction: asking for open on a closed install, or closed on an open one. It shows up in three ways. `initialize()` rejects with a `WindowsSandboxError` whose code is `wfp_loopback_mismatch`. `srt-win exec` exits 19, prints that same code on its error line and launches nothing. The dependency check reports an error when it is given the configuration.

Each of the three names the one install command to run, so Sofia can read her fix from the message.